# Ways to Advance in the MCP Project Without Writing Code

The Model Context Protocol (MCP) project describes how contributors grow into larger roles in SEP-2148, the MCP Contributor Ladder. This process proposal was created on 2026-01-15 and has Final status, so it records the design as accepted and does not reflect later changes. Alongside code contributions, it recognizes four other pathways to advancement.

**Specification work** covers drafting or refining the text of the spec, authoring or co-authoring SEPs (the project's numbered proposals), taking part in protocol design, and analyzing compatibility.

**Documentation** includes user guides and tutorials, API documentation and architecture documentation. Keeping existing content current counts as well, so a person who updates pages that have gone stale is on a recognized path.

**Community building** takes four forms: onboarding new contributors, facilitating working groups, supporting people on Discord and in GitHub discussions, and organizing events or representing the project at them.

**Quality and security** work consists of bug triage and reproduction, security review and analysis, test coverage improvement, and release validation.

The same proposal lists how the MCP community makes this effort visible. Contributors can appear in contributor lists such as `MAINTAINERS.md` and join GitHub teams that give them appropriate access. Release notes acknowledge contributors publicly, and community events offer speaking opportunities. Badges on community platforms are the fifth channel, but they are conditional: SEP-2148 lists them as recognition only if they are implemented.

A technical writer who maintains tutorials, a tester who validates releases and an engineer who co-authors a SEP are therefore each doing work that the ladder names as a pathway to advancement.